**How to lay out and write a skill for a Claude Code plugin**

These steps follow the example-skill template in the example-plugin of Anthropic's anthropics/claude-plugins-official repository.

1. Create the definition file. Put `SKILL.md` at `skills/skill-name/SKILL.md`. According to the template, no other file is required.

2. Add supporting files if the skill calls for them. All of these are optional, and they sit beside `SKILL.md`:

```
skills/
└── skill-name/
    ├── SKILL.md          # Main skill definition
    ├── README.md         # Additional documentation
    ├── references/       # Reference materials
    │   └── patterns.md
    ├── examples/         # Example files
    │   └── sample.md
    └── scripts/          # Helper scripts
        └── helper.sh
```

For a complex skill, the template's best practices recommend keeping reference materials in subdirectories.

3. Write the body against five guidelines. State what the skill helps with, so that its purpose is clear. Define the conditions under which it activates. Organize the information logically. Give concrete steps that can be acted on. Include practical examples where they help.

4. Limit the scope. The template advises keeping each skill focused on a single domain and avoiding overlap with the trigger conditions of other skills. Trigger conditions are the circumstances, written in the skill's `description` field, in which Claude should use the skill.

5. Check activation. The description should indicate clearly when the skill is to activate, and the template recommends testing that the skill does activate for the queries you expect.